Three iterations by default and 20 at most: those are the values for the optional `max_iterations` field when a Claude Managed Agents session is asked to do graded work. The field sits beside `description`, which holds the task, and `rubric`, which cannot be left out. A client can deliver them once the session exists, in which case no extra `user.message` is needed because the agent begins at once. It can also create and start the session in one call by placing a single such event in `initial_events`. The event is `user.define_outcome`, and the feature is called outcomes.